`extraBodyParams` is how the PHP SDK clears fields in a Claude Managed Agents (beta) agent update. It is a key inside `requestOptions`, and it maps each field name to `null`. The first argument below clears both the system prompt and the description, and the second clears the agent's tools. An agent's `name` and `model` are required and can't be cleared.

```php
requestOptions: ['extraBodyParams' => ['system' => null, 'description' => null]]

requestOptions: ['extraBodyParams' => ['tools' => null]]
```